# Code review: a smoke test for an MCP App server

A teammate added an MCP App, interactive UI shown inside a Claude conversation, to the `roll_dice` tool of Claude's JavaScript quickstart MCP server. They submitted this shell check:

```bash
post() {
  curl -sS -X POST http://localhost:3000/mcp \
    -H 'Content-Type: application/json' \
    -H 'Accept: application/json, text/event-stream' \
    -d "$1"
}
post '{"jsonrpc":"2.0","id":2,"method":"tools/list","params":{}}'
post '{"jsonrpc":"2.0","id":5,"method":"tools/call","params":{"name":"roll_dice","arguments":{"sides":6,"count":4}}}'
```

**Headers: approved.** Every request sends `Content-Type: application/json` and `Accept: application/json, text/event-stream` in a POST to the MCP endpoint.

**`tools/list`: approved, with an expectation to write down.** This call confirms that the tool points at its UI. The `roll_dice` entry should end with a `_meta` object naming the `ui://` resource.

**The URI appearing twice is not a bug.** The author flagged this output as a duplicate:

```text
"_meta":{"ui":{"resourceUri":"ui://quickstart/dice"},"ui/resourceUri":"ui://quickstart/dice"}
```

The MCP Apps SDK helper `registerAppTool` (from `@modelcontextprotocol/ext-apps` 1.7.5) fills in the legacy flat key `ui/resourceUri` alongside `_meta.ui.resourceUri`. Both hold the same URI.

**`tools/call`: check both halves.** The result should contain a `content` text block and a `structuredContent` object, for example `{"sides":6,"count":4,"rolls":[1,3,1,2],"total":7}`. The UI draws from the object, so seeing the text alone isn't enough. The rolls are random, so compare the shape and not the values.

**Change requested: fetch the UI itself.** The script proves that the tool names a resource but never asks for it. A host loads the UI with `resources/read`, passing the `ui://` URI, and the test should do the same:

```bash
post '{"jsonrpc":"2.0","id":4,"method":"resources/read","params":{"uri":"ui://quickstart/dice"}}'
```

With that line added, the script covers discovery, loading and the tool's data.